Who manages Claude Models on Google Cloud changes which APIs have preserved thinking, the feature on select models that decides whether Claude can use thinking blocks returned from previous turns. The Google managed version has it listed for the Messages API alone, as do Amazon Bedrock, Amazon Bedrock (bedrock-runtime), and both hostings of Microsoft Foundry. The Anthropic managed version joins the Claude API and Claude Platform on AWS as one of three platforms that also list a second API, Managed Agents.